**The TRES Transaction Story skill**

The TRES Finance plugin for Claude Code includes a skill named `tres-tx-story`, titled TRES Transaction Story. Its input is a transaction hash, the identifier of a single blockchain transaction. The skill fetches that transaction from TRES Finance, renders a flow diagram of all asset movements in it, and follows the diagram with a plain-English explanation of what happened.

Two kinds of request are meant to trigger it. In the first, a user supplies a hash and asks Claude to "analyze", "explain", "visualize", "diagram", "show me what happened in" or "tell the story of" a transaction. In the second, a user pastes a long hex string starting with 0x and asks anything at all about it. The skill's description is firm on this point: "Always use this skill for transaction hash analysis — do not attempt to answer from memory alone."

Every call that the skill makes goes to one server, the `TRES Finance MCP` server at `https://ai.tres.finance/mcp`. Work begins with authentication, in which Claude calls `get_viewer` with no arguments to verify the session. Fetching and parsing the transaction come next.

The picture itself is produced with the `show_widget` tool, also called the Visualizer, as an HTML widget that contains an inline SVG diagram. Claude may not start on the SVG immediately. A pre-render checklist has to be finished before a single SVG element is written, and it has three parts: preparing all label strings, counting the arrows and calculating the SVG height, and laying out the Y positions of the arrows.